Delete project in the Compliance API (Claude Enterprise only) can delete cloud sessions that came from a classic project. Upgrading a classic project, the kind that bundles chats, moves most of the owner's sessions in it to the new project, and the delete can remove some of them. A chat whose session is deleted stays, and Get chat messages still returns its messages. It can stop taking new messages and lose content that only its session held. Use Delete chat to remove it.